`requires_action` is a value of `stop_reason.type` on the `session.status_idle` event in Claude Managed Agents (beta). It means the session is waiting on you. The companion field `stop_reason.event_ids` lists the events the session is waiting on, so you know which ones to answer.

```
stop_reason.type       requires_action
stop_reason.event_ids  events the session is waiting on
```